"The signature is valid, so why is the reviewer blocking this?" asks a developer at a language-learning app. He had browsed the registry, picked a set of images for the link between Claude and the lesson database, and confirmed that Anthropic signed them.

The reviewer is right. With an MCP tunnel in Claude Enterprise, older signed releases also pass the signature check, so a valid signature cannot show that an artifact belongs to the release he intends to run.

The fix is to take four values from the MCP tunnel releases page instead of the registry: the chart version and the digests of the chart, `tunnel-gateway` and `tunnel-client`. Each digest starts with `sha256:`. Those values replace `<chart-version>`, `<chart-digest>`, `<gateway-digest>` and `<client-digest>` in the verification command and in the commands of every later upgrade step.